NetSuite is heavily customised from one customer to the next, according to the setup instructions of the Claude for Manufacturing plugin. For that reason Claude is told to report back which record types arrived and to show a sample of the fields that really came through. The instruction is one case of a wider warning in the plugin's `onboarding` skill against presuming any connector's standard schema.